Membership in a Claude Console organization and membership in a Claude Enterprise organization are not exclusive: a user can belong to both simultaneously. During a Claude Code migration from Console to Enterprise, the identity team can use this by leaving a group mapped to the Console organization in the identity provider (IdP). Members of that group retain Console API access. Adjusting the Console mappings this way is an optional step of SCIM provisioning.